# How to set up the iMessage plugin for Claude Code

The iMessage plugin in Anthropic's claude-plugins-official repository is a channel plugin that links iMessage to a Claude Code assistant. It runs only on macOS, and there is no external server or background process to keep alive.

**1. Grant Full Disk Access.** macOS TCC protects `chat.db`, the Messages database that the plugin reads. On the first read, macOS asks whether your terminal can access Messages. Click **Allow**. The prompt names the app that launched bun, which may be Terminal.app, iTerm, Ghostty or your IDE. If you declined or never saw the prompt, add your terminal under System Settings → Privacy & Security → Full Disk Access. Without this permission the server exits immediately with `authorization denied`.

**2. Install.** Run `claude` to start a session, then enter the command below. No environment variables are required.

```
/plugin install imessage@claude-plugins-official
```

**3. Relaunch with the channel flag.** The server will not connect until you exit the session and start a new one:

```sh
claude --channels plugin:imessage@claude-plugins-official
```

Confirm that `/imessage:configure` tab-completes.

**4. Text yourself.** An iMessage to yourself from any device reaches the assistant immediately, because self-chat bypasses access control. When the first reply goes out, macOS shows an Automation prompt reading "Terminal wants to control Messages". Click OK.

**5. Admit other people.** The default policy is `allowlist`, so texts from anyone else are dropped silently, with no auto-reply, until you add their handle. A handle is a phone number or an Apple ID email:

```
/imessage:access allow +15551234567
```